**Q: I've managed media budgets for years and I'm wary of tools that touch live spend. As I understand it, the forecasting skill in the Automations.app PPC plugin only plans and leaves spend alone. Correct?**

Correct. The listing for PPC & Paid Media Skills - Automations.app in the Claude marketplace says that the `ppc-budget-forecast` skill works "without changing spend." What it builds is planning material of three kinds: media forecasts in low, base and high versions, budget allocations, and pacing plans. Budget forecasting is one of the areas named for this Automations.app plugin's 12 agent skills, and `ppc-budget-forecast` is described as producing those low/base/high forecasts, allocations and pacing plans while spend stays unchanged.